**Notability Learn: turning unread notes into study material**

Notability is a digital note-taking app made by a North American software startup. Millions of students and professionals use it to capture ideas by handwriting, typing or recording audio. Its AI study layer, Notability Learn, uses Claude to convert a student's own notes into flashcards, quizzes and summaries.

The feature addresses a habit that Matt Todd, Senior Engineer at Notability, described this way: "Most notes students take are one touch: they create them and never view them again." Studying has traditionally meant building flashcards by hand or finding online review material that may not match what was taught in class. Notability wanted exam prep in which students assemble and organize nothing beyond the notes they already have. Marc Provost, the Chief Product Officer, said Learn "is like a personal trainer," designed to remove as much friction as possible.

Claude writes all three kinds of material that Learn offers:

- **Flashcards** are generated from a user's notes and answered a request that users had made for years.
- **Multiple-choice quizzes** include an "Explain This" button, and Claude writes both the questions and the explanations.
- **Live Smart Notes** are structured summaries that Claude builds in real time from an audio recording.

Provost said the gap between models showed in the quiz questions: "Claude performed much better than other models, for example, on generating questions that were accurate, challenging, and varied." Summarizing mattered as much, because Learn condenses long, complex material for the student, and he called Claude's ability to synthesize information "unmatched." These are Provost's assessments in Anthropic's customer story on Notability, which lists Claude Haiku 4.5 and Claude Sonnet 4.6 as the models behind Learn.